Spending $0.84 USD per attempt instead of $0.33 USD raised the score from 77.8% to 86.6% on the repository tasks in Anthropic's internal agentic-coding benchmark. Seen from the other side, the cheaper choice costs about two fifths as much and scores about 9 points lower. No advisor model was involved, and effort stayed at each model's default. The pricier option was Claude Opus 5.5 at `medium`; the cheaper one was Claude Sonnet 5.5 at `high`.